A customer relationship app has 60 actions that its assistant can take, such as creating contacts and scheduling calls. On Claude Opus 5.5, the developer wrote a router that picked at most 20 schema-enforced actions per request, and trimmed optional fields to stay within the caps.

Claude Opus 5.6 makes that workaround unnecessary. Its complexity limits for strict tool use and structured outputs are higher than those of Claude 5.5 and earlier models. One request can carry 256 strict tools, up from 20, so all 60 fit. The limits on optional parameters and union-type parameters don't apply on Claude Opus 5.6.

The remaining JSON Schema limitations are still in force. A custom tool should get `strict: true` only if its `input_schema` fits them; for example, every object must set `additionalProperties: false`. Most keywords outside JSON Schema return a 400 error as well.